An aquarium shop's care advisor, written with the Anthropic Python SDK, loops over Claude's response and tries to answer every tool call it finds. When Claude asks for a species page on the web and a reading from the shop's tank sensor together, the loop has nothing sensible to return for the page.

It should return nothing for it. A `server_tool_use` block is a call that the Claude API executes, so your code never writes a `tool_result` for one. Only `tool_use` blocks, the client tools, are yours to answer. Filter on `block.type`, set `tool_use_id` to `block.id`, and put the tool's output in `content`:

```python
tool_results = [
    {
        "type": "tool_result",
        "tool_use_id": block.id,
        # Run your tool here. This example returns a fixed string.
        "content": "Tank 4: 25.5 C, pH 7.1",
    }
    for block in response.content
    if block.type == "tool_use"
]
```

The deferred `web_fetch` runs when these results are sent back.